Nadia, a novelist on a Max plan, kept one enormous running conversation with Claude from her phone while it worked on manuscript files on her computer. She wants to resume that discussion elsewhere and hold on to as much of it as possible.

Her conversation lives in Dispatch, the retired limited beta feature in Claude Cowork. "Copy to project" (Pro, Max, and Ultra plans) adds the chat history to the project's Library as a file that Claude can read, so she can continue where she left off.

Very long chats keep the newest messages, up to 20 MiB when copying and 64 MiB when downloading. Since Nadia can do both, she can copy to continue working and also click "Download files" for the larger limit. Both buttons are in Claude Desktop under Settings > Desktop app for at least 30 days after her notice appears.